**What kinds of apps actually use the one-hour option in Claude's prompt caching? I'd like concrete scenarios.**

The 1-hour cache (`"ttl": "1h"` inside `cache_control` on the Messages API) costs extra. It suits prompts likely reused less often than every 5 minutes but more often than hourly. Three typical situations are:

- An agentic side-agent whose task takes longer than 5 minutes, which outlasts the default cache lifetime.
- A long stored chat conversation in which you generally expect that the user might not respond within the next 5 minutes.
- Latency-sensitive work where follow-up prompts might be sent after more than 5 minutes.

A prompt sent more often than every 5 minutes doesn't belong on this list. The 5-minute cache keeps refreshing at no additional charge in that case.